The advisor strategy is a pattern for agents that appears in the Code with Claude session "Getting more out of the Claude Platform". Anthropic's description of the session says that viewers will learn to "use the advisor strategy for a cost-effective intelligence boost." It is the last capability that the description lists, following prompt caching, tool search, programmatic tool calling and compaction.